A product manager has forty findings about a rival's new offering and needs to know which few deserve his team's attention on Monday. An unordered list would leave him doing the sorting himself. The `/summarize` slash command in the research-agent demo of Anthropic's anthropics/claude-agent-sdk-demos repository handles this in its second part, Key Insights, which is written as bullet points:

```markdown
### 2. Key Insights (Bullet Points)
- Top 5-7 most important findings
- Ranked by significance
- Each insight should be actionable
```

Three requirements apply. The list is limited to the five to seven findings that matter most, it is ordered by significance, and every insight should be something a reader can act on. The findings come from the research notes saved in `files/research_notes/`.